Mateo builds an internal status page and wants each Anthropic Workspace to show its age, whether it has been retired, and the same color that colleagues see in the Anthropic Console.

Three read-only attributes of the `anthropic_workspace` data source in the Anthropic Terraform provider cover this. `created_at` is an RFC 3339 datetime string for when the Workspace was created. `archived_at` is an RFC 3339 datetime string for when it was archived, and it is `null` if the Workspace is not archived. `display_color` is the hex color code that represents the Workspace in the Anthropic Console.

Because `archived_at` is `null` for a Workspace that is not archived, a null check gives Mateo his retired flag:

```hcl
output "is_archived" {
  value = data.anthropic_workspace.team.archived_at != null
}
```